**Q: Do I need to explain in `system` that Claude is operating a sandboxed desktop, or does adding the computer use tool handle that?**

The Claude API handles it. Including the computer use tool in a request causes the API to generate a system prompt specific to computer use. It resembles the tool use system prompt but opens with:

> You have access to a set of functions you can use to answer the user’s question. This includes access to a sandboxed computing environment. You do NOT currently have the ability to inspect files or interact with external resources, except by invoking the below functions.

Your own `system` parameter is still respected, as with regular tool use. The API uses it when constructing the combined system prompt, so your task-specific instructions keep their place there.